An IT manager at a publishing house wants editors to keep their old Claude Desktop conversations after the move to the Enterprise Admin Console. She turned on the right option on Monday, then uploaded the old configuration file on Tuesday, and she wonders whether her choice survived.

The option is the **Automatically import earlier third-party sessions** switch. It is under **Organization settings > Desktop 3P**, on the **Capabilities** page, below **Claude.ai data import**. When it is on, Claude Desktop migrates users' earlier work. When it is off, the migration is skipped. Its default depends on the inference provider.

Her doubt is justified, because an imported configuration file can turn automatic import on or off. She should look at the switch again after clicking **Replace configuration**, and do so before any editor signs in.